**A plugin eval run scored 0 but `error` is `null`**

In `claude plugin eval` results for a Claude Code plugin, a zero score alongside a `null` `error` can mean that an MCP mock halted the run, whether by `expect:`, by `abort_when` or by the agent-mock call budget. Checking `error` alone won't reveal this. The `server`, `tool` and `reason` are recorded in a separate field present in that situation, `cases[].arms.with[].aborted`.